`Output preference`, the stored document format setting in Anthropic's Small Business plugin, may be unset when a governed skill runs. The plugin's document format file then tells Claude to ask once, briefly: "Quick one — want this as a page here, a Word doc, a Notion or Canva page, or does it depend?" The answer is saved as that line in the `## Business context` block so it is never asked again. The deliverable does not wait on a reply. If the owner is mid-task and would rather answer later, the run defaults to an HTML artifact.